`user_ids[]`, `period[]`, `status[]` and `actor_ids[]` are multi-value filters in the Claude Enterprise Spend Limits API. Each value gets its own copy of the bracketed name:

```text
user_ids[]=user_01AbCdEfGh&user_ids[]=user_01JkLmNoPq
```

These filters also bind pagination. A cursor belongs to the filters that issued it, and presenting an old cursor after changing any of them produces a 400 with the message "cursor does not match current query parameters". Recover by beginning a new sequence at the first page.